A contractor inherits an older support-call widget that draws video onto a canvas. After a refactor the picture is gone, and he sees that the code now creates the canvas in script without ever placing it on the page.

The widget uses `renderVideo()` from the Zoom Video SDK for Web. That method is deprecated, and `attachVideo()` should be used instead. For cases where canvas rendering must stay, the Video SDK Web reference in the partner-built Zoom plugin (anthropics/knowledge-work-plugins) says the canvas has to exist in the DOM already:

```javascript
// CORRECT: Canvas exists before rendering
const canvas = document.getElementById('my-canvas');  // Already in DOM
await stream.renderVideo(canvas, userId, 640, 360, 0, 0, 3);
```

His broken version matches the pattern marked wrong, because a canvas that is created but never added to the DOM won't display:

```javascript
const canvas = document.createElement('canvas');
await stream.renderVideo(canvas, userId);  // Won't display!
```